Files API usage raises the memory that a busy self-hosted Claude Managed Agents server needs by 1 GiB. The base recommendation is 8 GiB, so the total becomes 9 GiB for each server, while the CPU figure stays at 4 vCPUs. This sizing is for servers whose dynamic workflow runs often approach 128 concurrent workflow agents, the number allowed by the default `scheduler.max_concurrent_turns`. Dynamic workflows are a beta feature in which an agent's script starts many other agents and combines what they return.